An academic publisher uses an agent to convert a journal's back issues, a project that starts and stops over a whole quarter. The developer has been assuming that the agent's working environment will still be there whenever an editor returns to it.

Claude Managed Agents (beta) keeps sandbox state for 30 days after the sandbox is created. The period is counted from creation, so a sandbox created on March 1 has its state kept for the 30 days that follow that date. A quarter-long project cannot count on one sandbox's state lasting throughout.

Session history follows a different rule: it is kept until you delete the session. The developer should plan the conversion around the 30-day window for sandbox state and treat it separately from the record of the session's events.